A pharmacy-shelving robot vendor runs a support agent pinned to `claude-opus-4-6`. Before attaching an outside parts-catalog server, the developer asks whether the model has to change first.

It does not. The MCP connector in Claude Managed Agents (beta, header `managed-agents-2026-04-01`), which attaches Model Context Protocol (MCP) servers, supports these models:

- **Opus:** `claude-opus-5-6`, `claude-opus-5-5`, `claude-opus-5`, `claude-opus-4-8`, `claude-opus-4-7`, `claude-opus-4-6`, `claude-opus-4-5-20251101`
- **Sonnet:** `claude-sonnet-5-6`, `claude-sonnet-5-5`, `claude-sonnet-5`, `claude-sonnet-4-6`
- **Haiku:** `claude-haiku-5-5`, `claude-haiku-4-5-20251001`
- **Fable:** `claude-fable-5-2`, `claude-fable-5-1`, `claude-fable-5`
- **Mythos:** `claude-mythos-5-2`, `claude-mythos-5-1`, `claude-mythos-5`, `claude-mythos-preview`

Since `claude-opus-4-6` is on the list, the developer can leave the `model` value as it is and add the server to the agent's `mcp_servers` array, with a matching `mcp_toolset` in `tools`.